The `tools` array of a Claude Messages API request is where the browser use tool gets enabled. It takes one entry whose `type` is `browser_toolset_20260801`, and that entry has no `name` field. This Python SDK request gives `claude-opus-5-6` access to a browser that your application runs:

```python
client = anthropic.Anthropic()

response = client.messages.create(
    model="claude-opus-5-6",
    max_tokens=2048,
    tools=[{"type": "browser_toolset_20260801"}],
    messages=[
        {
            "role": "user",
            "content": "Go to example.com/docs and find the pricing link.",
        }
    ],
)
print(response)
```